**What's the lowest-latency way to spot a runaway Claude token burn at the org level?**

Read the legacy Admin API report `GET /v1/organizations/usage_report/messages` with `bucket_width=1m` or `bucket_width=1h`. It runs about 30 minutes behind, while the beta Usage and Cost Analytics API typically takes up to 4 hours and can take 24.

Two details affect an alert. A bucket, meaning one time slice of the report, appears only after it has ended, so the hour in progress is missing from a `1h` read. And `bucket_width=1d` stops at the last UTC midnight, which hides today entirely.

Keep repeated polling to about once a minute. The report needs raw HTTP because it isn't in the SDKs, and it is unavailable on Claude Platform on AWS.